**Q: I'm new to the code-modernization plugin and I've been asked to sign off on a Modernization Brief. Is there one place that collects the things I personally have to decide, or do I have to dig through the whole document?**

There is one place: section 7, Open Questions. The Modernization Brief is the phased plan written to `MODERNIZATION_BRIEF.md` by the plugin's `/code-modernization:modernize-brief` command, and section 7 lists everything that needs a human decision before Phase 1. Each item is a checkbox that you, as the approver, tick. For example, if a person reviewed the business rules with `/code-modernization:modernize-review` and marked a rule `wrong` or `discuss`, that rule appears in section 7 as an open question with the reviewer's note.